**When to stop using the `thread` field for a conversation**

Some conversations, very large ones for instance, may be impossible for the Claude Messages API to store on the server. The sign is a specific sequence: a 404 with `thread_not_found`, then a fresh create request holding the whole history (a replay), then the same error on the very next continue request. At that point, drop message threads (beta) for this conversation and send it in full as an ordinary request with `thread` left out.